`claude --debug-file ./settings-read-2.log` is the command for re-checking a Claude Code session after you turn off a mod suspected of refusing Claude Code's request for settings:

```bash
claude --debug-file ./settings-read-2.log
```

Run it from your shell, followed by the flags the session originally started with, and pick a new log path on every round. Search the resulting file for `refused to the engine`. While the line still shows up, turn off the next mod and repeat. Once it disappears, the mod you turned off last is the one that refused, so leave it off.